**`stockout_velocity` and `sizing_velocity` compared**

Anthropic's inventory-planner skill, part of the small-business plugin in the anthropics/knowledge-work-plugins repository, plans with two daily sales rates that must not be mixed up. Both come from an item's 7-day rate (units sold in the last 7 days ÷ 7) and 28-day rate (units sold in the last 28 days ÷ 28).

| | `stockout_velocity` | `sizing_velocity` |
|---|---|---|
| Value | The higher of the 7-day and 28-day rates | The 28-day rate |
| Used for | Days of cover and the stockout date | The reorder quantity |
| Intended attitude | Pessimistic | Sober |

The skill describes the mismatch as deliberate. A stockout date that comes early costs a little carrying cost, whereas one that comes late costs the sale and sometimes the customer. Order quantities carry the opposite risk: 60 days of stock sized from a one-week spike is, in the skill's words, "how cash gets buried."

Only the pessimistic rate appears in the cover formula, which estimates how many days the stock will last:

```
days_of_cover = (stock_on_hand + units_on_order) ÷ stockout_velocity
```

The numerator includes units already on order. An item with 4 days on the shelf and a pallet landing Thursday is not about to stock out, and marking it urgent would teach the owner to disregard the urgent list.

Because two rates are in play, the skill directs Claude to say which one produced each figure. An owner who reads "running out on the 5.8 rate, ordered on the 4.1 rate" can override either in seconds. A single label covering both, such as "planning velocity", is ruled out, since the two numbers diverge on exactly the items that matter most.